Tidying a stored history is where a harness can get into trouble with replayed thinking on the Claude API. An instruction added at turn five, or a message that applied to a single turn and has since been cleared, may look like clutter. Left where it is and resent word for word, neither one fails the preserved-thinking prefix check for edits before a thinking block. The rule covers mid-conversation `role: "system"` messages and cleared turn-scoped messages, and it holds only for in-place, verbatim replay.